Multiply the list length by eight to recover the real dimension of a bit-packed Voyage AI embedding: 32 returned integers stand for 256 dimensions. The list is short because each 8-bit integer carries eight quantized single-bit values, making its length 1/8 of the embedding's dimension. This shape appears when the request sets `output_dtype="binary"` or `output_dtype="ubinary"` on a model that supports those data types.